**`SDKConversationResetMessage` (Claude Agent SDK, TypeScript)**

`SDKConversationResetMessage` is emitted when the session's conversation is replaced without ending the session. In a `query()` call of the TypeScript Agent SDK, only `/clear` and its aliases produce it. On receipt, mount an empty transcript under `new_conversation_id` and discard any session title you have cached.

```typescript
type SDKConversationResetMessage = {
  type: "conversation_reset";
  new_conversation_id: UUID;
  uuid: UUID;
  session_id: string;
  trigger?: "clear" | "plan_mode_exit" | "fresh_session" | "onboarding";
  user_message_uuid?: string;
  timestamp?: string;
};
```